**When the launching app owns the cloud credential**

Sometimes the credential Claude Code uses belongs to the app that launched it. Refreshing keys or checking roles yourself isn't the remedy then. Retry the request, or ask your administrator. Claude Code signals this situation with an action hint saying that credentials are managed by this environment. Because the hint text differs from one setup to another, identify the error by its fixed opening words: `Google Cloud authentication failed` for Google Cloud's Agent Platform, or `Microsoft Foundry authentication failed` for Microsoft Foundry.